There is no earlier number to go back to. The maker of a birdwatching trip-log summarizer never configured file expiry; he only typed a new line into `.env` while rolling back self-hosted Claude Managed Agents on Docker Compose:

```
CMA_SANDBOX_WORKSPACE_KEEP=0
```

That line turns off idle cleanup, the deletion of a session's `/workspace` files after a set idle time. Because he added it himself, he turns cleanup back on by deleting it from the running release's `.env` instead of choosing a value. Without the line, the default limit is 7 days.

He copies the logs he wants first, because sessions past the limit can lose their files within minutes of the change being applied. With no session running, he applies it with `docker compose up --build -d` in that release's Compose directory. All of this waits if he runs 0.17.x or earlier or recently restored a backup.